**Q: I juggle two coding tasks at once in Claude Desktop, and I'd love to see both sessions together. Also, my diff pane feels cramped. Any options?**

Claude Desktop v1.44121.1 (2026-09-02) addressed both points in Code. For the two sessions, it added a Split View submenu to the View menu, which opens a new session either beside the current one or below it.

For the cramped diff, the same release allowed side panes to open in a window of their own. That covered the diff, terminal, plan, and preview panes, among others. You can therefore keep two sessions in a split layout and move the diff pane out into its own window.